**Sorting batch outcomes without loading the whole file**

Grouping the request IDs of a big Claude Message Batch by outcome can be done in Python while keeping memory use low, since results arrive in chunks and are handled individually. For each item, `result.custom_id` says which request it belongs to and `result.result.type` says how it ended. The SDK method of the Message Batches API that streams them is `client.messages.batches.results`.

```python
import anthropic

client = anthropic.Anthropic()
by_type = {}
for result in client.messages.batches.results("msgbatch_01HkcTjaV5uDC8jWR4ZsDV8d"):
    by_type.setdefault(result.result.type, []).append(result.custom_id)
print(by_type)
```